Disputes, new sellers and high-value transactions are three cases in which PayPal holds funds differently, so settlement lag varies by transaction type. A forecast that gives every PayPal receipt a flat 1–2 business day settlement therefore ends up overconfident about when the money arrives. This claim appears in `gotchas.md`, the list of known edge cases for the cash-flow-snapshot skill in Anthropic's Small Business plugin.